**Review thread: a pull request that raises both session size limits**

The proposed edit to the settings file of a self-hosted Claude Managed Agents server, titled "Stop long sessions from dying":

```yaml
limits:
  max_event_read_bytes: 4294967296
  max_model_request_bytes: 134217728
```

**Overall.** These are the right two keys to look at. One bounds the bytes of a thread's events read into memory, the other bounds the bytes of messages in one model call, and hitting either can end a very long or large session permanently. Both proposed values clear the 1 MiB minimum for a non-default value. I'm still requesting changes on both lines.

**`max_event_read_bytes`.** The pull request doesn't touch the container's memory. Raising this setting alone can run the server out of memory. Please remove the line and raise the memory limit instead. The default, `0`, already scales the read limit with the container's memory limit.

*Author:* I assumed `0` meant unlimited and that something else was capping us.

*Reviewer:* It does for some keys, such as `limits.max_streams_per_session`. Here `0` means "based on memory", and a turn that reads a thread above the resulting limit ends the session.

**`max_model_request_bytes`.** This doubles the 64 MiB default (`67108864`, also exposed as `CMA_LIMITS__MAX_MODEL_REQUEST_BYTES`). The one valid reason for an increase is a model gateway that accepts larger calls, and the description doesn't say ours does. Exceeding the limit doesn't end a session right away: the server first drops images and PDFs, then summarizes. The session ends only if the messages are still too big after both steps.

**Verdict.** Revert both lines, and open a separate change for memory.